To run agents and inspect their message streams, the vulnerability detection notebook in the Claude Cookbook (April 2026) needs `query` and `ClaudeSDKClient`, the `ClaudeAgentOptions` class, and the types `Message`, `AssistantMessage`, `ResultMessage`, `TextBlock` and `ToolUseBlock`. All eight come from one Python module, spelled with underscores:

```python
from claude_agent_sdk import (
    AssistantMessage, ClaudeAgentOptions, ClaudeSDKClient, Message,
    ResultMessage, TextBlock, ToolUseBlock, query,
)
```

A notebook cell makes that module available, along with `python-dotenv`:

```
%pip install -U claude-agent-sdk python-dotenv
```

The hyphenated package `claude-agent-sdk` is the Python Claude Agent SDK.